**Questions and answers about collaborating on artifacts in Claude**

*What kinds of things can I create and share?*
Right from a chat in Claude, you can create and share artifacts such as documents, slide decks, designs, animations, and even dashboards that update on their own. "Artifact" is the name for these items that Claude builds. The set that you can make and share depends on your plan.

*Why share an artifact instead of sending a file?*
A shared doc removes the loop of downloading, sharing, editing, and sending back. Your team works together on the same doc in Claude, and people see each other's comments and changes as they happen.

*My notes are incomplete. Can Claude still produce a useful team doc?*
Add connectors like Slack and Google Drive. With those added, Claude can fill in the gaps when it creates an artifact such as a team doc from your notes.

*Can I send someone a link to the artifact?*
Yes. You can share links that let others view and edit an artifact directly on its own webpage.

*How do I catch up on a shared artifact after some time away?*
Go back to the artifact and ask Claude about it. A question such as "What did the team get done this week?" gets a summary from Claude. You can return to a shared artifact later at any time and ask this kind of question.